**Q: I'm reviewing a financial model from the claude-agent-sdk-demos Excel agent and some cells have a yellow fill. Does that mean those formulas are broken?**

Yellow isn't defined as an error marker. In the color standards that the demo's `xlsx` skill sets for financial models, a yellow background (RGB 255,255,0) marks key assumptions needing attention or cells that need to be updated.

It is the one background convention in that list, since the other entries define text colors. The meaning holds unless the user or an existing template specifies otherwise, so a model built on a template with its own conventions may use yellow differently.